**`CLAUDE_RUNNER_DISABLE_RENEWAL_WARNING`**

`CLAUDE_RUNNER_DISABLE_RENEWAL_WARNING=1` stops the Claude Code self-hosted runner from posting `The server has refused to renew this session's access to the model` in a session. After each refusal, the runner waits until the next scheduled renewal to ask again. The variable is unset by default, is read from the environment only, and requires Claude Code v2.1.319 or later. The runner executes cloud sessions on your hosts in a self-hosted environment, which is in public beta on Team and Enterprise plans.